**Keeping a VS Code conversation with Claude uncluttered**

Tool calls, their results, and Claude's thinking can be folded into expandable rows in the chat panel of the Claude Code VS Code extension. The option that does this is **Focus view**, which you pick after typing `/` in the prompt box. A different need is a quick question that should not become part of the conversation. For such a side question, start the prompt with `/btw` and write the question after it.